An analyst building a Claude-based sales-call summarizer sets up a spreadsheet of cost experiments. Her columns are model, effort and "cache on or off," each treated as an option to try. Some rows show surprising costs, yet no request returned an error.

Prompt caching does not belong among the options. In an eval-driven cost-reduction search for a Claude app, caching is configuration, something to get right and keep right, and not a lever to search over. Its health gates the accuracy of every cost measurement taken afterward.

The absence of errors proves little, because the dominant failure mode of caching is silent invalidation: the cache stops being read and nothing announces it. She should drop that column and keep caching healthy in all rows. For each row, she confirms that `cache_read_input_tokens` is nonzero in the Claude API responses before trusting the recorded cost.